**`client.beta.agents.create` with mixed tools**

`client.beta.agents.create` in the Claude Python SDK defines a Claude Managed Agents agent, and its `tools` list can hold the prebuilt toolset and a custom tool together. A custom tool has the type `custom`, a name, a description and an `input_schema`. In this call, `MODEL` is your model ID and `BETAS` holds the values for the `betas` parameter.

```python
agent = client.beta.agents.create(
    name="release-notes-helper",
    description="Looks up a package version and reports on it.",
    model=MODEL,
    system="You are concise. Use tools when they help. Reply in two sentences or fewer.",
    tools=[
        {"type": "agent_toolset_20260401"},
        {
            "type": "custom",
            "name": "get_latest_version",
            "description": "Return the latest released version of a package on the internal registry.",
            "input_schema": {
                "type": "object",
                "properties": {"package": {"type": "string"}},
                "required": ["package"],
            },
        },
    ],
    betas=BETAS,
)
```

The returned agent has an `id` and a `version`.